**Finding out whether a person or an API key created a Claude Enterprise plugin**

To tell a plugin made by a person from one made by an API key, check the actor type that the Claude Enterprise Plugins API reports. An object such as `{"type": "api_actor", "api_key_id": "apikey_..."}` points to a key. An object such as `{"type": "user_actor", "user_id": "user_...", "email_address": "..."}` points to someone in claude.ai, and the email address may be `null`. Code should also tolerate unfamiliar actor types and a `null` value, which means that no creator is on record; Git-synchronized plugins are one such case. The field holding this information is `created_by`.